Novelists work with a manuscript-editing assistant one chapter at a time, and the conversation keeps growing. The developer would like it shortened only when it is really getting large, and preferably at the end of a chapter, not in the middle of a scene.

On-demand compaction on the Claude API, in beta, leaves the timing to application code. A request with `"compaction": {"type": "summarize"}` and the `compact-2026-09-04` beta header can go out after any completed turn, and Claude returns a summary block in place of a reply.

To decide, the app estimates the size of the next request, for example by adding `input_tokens` and `output_tokens` from the last response's `usage`. It compares that figure with a limit of its own choosing. The limit belongs below the model's context window, because the conversation must still fit the window when the compaction request is sent.